A market analysis becomes more targeted as Claude is given more context, so it helps to share the research, company data or templates already on hand. After downloading Claude Desktop and starting a Claude Cowork session, a user has two ways to do that. The + button adds files individually, and for a folder of material the choice in the chat bar is "Work in a folder".